A fifth message to someone who ignored the first four annoys them without converting them, so four unanswered touches end an outreach effort. Three other events end it as well, each with its own action. A reply passes the contact to the owner. A removal request makes the stop permanent and is recorded. A hard-bounced email gets the contact flagged as bad, which keeps other skills in the plugin from trying the address again. These four stopping conditions are defined by outreach-composer, a skill in Anthropic's Small Business plugin.